Whether you identify a model on Amazon Bedrock by an application inference profile ARN or by an inference profile ID, Claude Code takes it through the same environment variable. In PowerShell, the ARN form comes first here and the ID form second:

```powershell
$env:ANTHROPIC_MODEL = "arn:aws:bedrock:us-east-2:your-account-id:application-inference-profile/your-model-id"

$env:ANTHROPIC_MODEL = "us.anthropic.claude-sonnet-4-6"
```

Only one of these lines is needed. Both assign the variable that chooses the primary model, `ANTHROPIC_MODEL`.